# Writing a retrying, cancellable helper for the Anthropic TypeScript SDK, stage by stage

A contributor to anthropics/anthropic-sdk-typescript who adds a helper that retries requests and supports cancellation meets several rules from the repository's `CLAUDE.md`. They arrive in roughly this order.

**First, the loop.** The guide counts retry loops that differ from the client among its common mistakes. The remedy has two parts: `jitter` randomizes each delay, and `backoff` or `Math.min` puts a cap on it.

**Second, cancellation.** Leaking through abort listeners is another listed mistake. The existing model is `makeCleanup`, found in `src/internal/request-signal.ts`, whose listener is built in a separate function just as in `_makeAbort`. To connect controllers, the contributor uses `linkAbort`, which returns a cleanup function, and that function must then be called.

**Third, any hand-written field list.** If the helper enumerates generated fields and a missed member would cause a bug, the list needs a tripwire, meaning a test that catches the omission. The repository already has examples to follow: `tests/lib/TracksToolInput.test.ts`, and the `Record<keyof …, true>` constants in the two stream tests, `tests/api-resources/MessageStream.test.ts` and `tests/api-resources/BetaMessageStream.test.ts`.

**Fourth, test placement.** Tests for one of the platform packages, which are `aws`, `bedrock`, `foundry`, `google-cloud` and `vertex`, sit in `packages/<name>-sdk/tests/`.

**Last, end-to-end coverage.** When the work touches the tool runner, its end-to-end tests replay decompressed `nock` fixtures kept in `tests/lib/tools/nockFixtures/`. Those tests contact the real API in one case only, when `NOCK_RECORD=true` is set to re-record the fixtures.